At one plant, the operations director notices that defects blamed on vendors get written up by the quality team and then sit, because the buyers work in separate software and never see them. He asks whether any tooling links the two groups.

Anthropic's claude-for-manufacturing plugin addresses this with its supplier-caused flag contract, the payload that `root-cause-capa` passes to `supplier-quote-request`. It is "the only cross-area handoff in the plugin", and for that reason its schema is defined explicitly. The contract describes itself as the plugin's cross-area proof point: a quality finding automatically starting a sourcing action. According to the contract, this essentially never happens today, because quality and purchasing live in different systems and different departments. The explicit schema spells out, field by field, what crosses from the investigating skill to the sourcing skill.